Marta runs IT for a furniture manufacturer. Staff already tag some files and messages with Microsoft labels, and she has been emailing reminders asking people not to open Claude on anything with one particular tag. People forget.

Sensitivity label blocking replaces the reminders. On Enterprise plans, an organization can choose Microsoft Purview sensitivity labels that Claude for Excel, PowerPoint, Word, and Outlook do not work with. While a document or email has a blocked label, Claude does not read it, and the task pane where Claude appears shows a message instead. The block holds even if the user normally has access to the file, and it applies when members sign in with an account in the Claude organization.

Not all files or surfaces are covered. Pasted text and calendar items, for example, are not checked, so Marta should not treat the setting as a replacement for her organization's own access controls.